A climbing-gym membership app keeps its self-hosted Claude Managed Agents server in Docker Compose. The developer wants to confirm that the server can reach the secret manager holding its agents' credentials, and his old notes come from an x86 machine, while the new one is Arm.

The check is `validate-store`, which creates, reads, and deletes a test secret under the server's reserved name prefix. It has to run with the server's environment, and under Docker Compose that means inside the server's container:

```bash
docker compose exec cma-server /opt/cma-server/bin/linux_amd64/cma-server validate-store -config /etc/cma-server/config.yaml
```

On Arm, `linux_arm64` replaces `linux_amd64` in the path, so his command becomes:

```bash
docker compose exec cma-server /opt/cma-server/bin/linux_arm64/cma-server validate-store -config /etc/cma-server/config.yaml
```

Exit code `0` and a last line that says `pass` mark a successful run.